A screenwriting app on Claude Opus 5.6 offers a "stop asking for second opinions" button in the middle of a session, and the product team will not give it up. Pressing it produces a 400.

Removing the Claude API advisor tool, or changing its `model` or `caching`, invalidates earlier thinking blocks, and Claude Opus 5.6 enforces the history-editing check for every account. Setting `thinking.block_binding.prefix_mismatch_behavior` to `"drop_block"` (beta `thinking-binding-controls-2026-08-01`) avoids that 400. In Python:

```python
response = client.beta.messages.create(
    **params,  # model, tools without the advisor, messages, ...
    thinking={**thinking_config,
              "block_binding": {"prefix_mismatch_behavior": "drop_block"}},
    betas=["advisor-tool-2026-03-01", "thinking-binding-controls-2026-08-01"],
)
```

The setting belongs on the request with the edit and on every request after it, so store it with the conversation. Separately, removing the tool while an advisor call is pending (after `pause_turn`, or `tool_use` in the same turn) returns a 400.